An IT support technician gets three tickets about the same Claude Code plugin. One user can't connect, another can't find the tools, and a third keeps getting rejected at sign-in.

The `mcp-integration` skill in the plugin-dev plugin (anthropics/claude-plugins-official) lists fixes for these common MCP (Model Context Protocol) issues.

**Server not connecting:** check that the URL is correct, verify that the server is running (for a stdio server, which is a local process), check network connectivity, and review the authentication configuration.

**Tools not available:** verify that the server connected successfully, check that tool names match exactly, run `/mcp` to see available tools, and restart Claude Code after config changes.

**Authentication failing:** clear cached auth tokens, re-authenticate, check token scopes and permissions, and verify that environment variables are set.